`verdicts` is an optional field in a response to a Safety Case, sent through Anthropic's Safety Cases API (beta). It lets a team judge the case's flagged messages separately. The field is a list, and each entry has an `item_id`, a `determination` and a `policy_category`. The `policy_category` is a category or `null`, and it is always `null` when the determination is `no_violation`.